**Bringing site data over from another browser**

Recruiter Dmitri uses the built-in browser in the Claude desktop app and would like to carry over cookies and site data from his usual browser instead of setting everything up by hand. A coworker says this worked for her earlier, so the help desk wants to know whether something changed for the whole company. An organization setting lets members import cookies and site data from other browsers into the Claude desktop app's built-in browser.

The help desk can confirm a change through the Claude Compliance API. The call is `GET /v1/compliance/activities`, and the record sits in the `updates` array of a `ClaudeOrganizationSettingsUpdated` activity under the type `built_in_browser_data_import_enabled`. Comparing `previous_value` with `current_value`, each an optional boolean or null, shows how the setting moved.